To express an acquisition as a multiple, an analyst adds the debt assumed to the equity purchase price and subtracts the cash acquired. Dividing that sum by the acquired company's revenue, EBITDA or EBIT over the last twelve months (LTM) yields EV/Revenue, EV/EBITDA and EV/EBIT, the enterprise value ratios also used for trading comps. The sum itself is called transaction value, and this calculation is how `valuation-methodologies.md`, in the initiating-coverage skill of Anthropic's equity-research plugin (anthropics/financial-services repository), derives multiples for precedent transactions analysis.